**curl one-liner for a workspace's rate limits? And is the version header mandatory?**

This calls the Claude API's beta List Workspace Rate Limits endpoint:

```bash
curl https://api.anthropic.com/v1/organizations/workspaces/$WORKSPACE_ID/rate_limits \
    -H 'anthropic-version: 2026-10-21' \
    -H "Authorization: Bearer $ANTHROPIC_API_KEY"
```

Set `WORKSPACE_ID` to the ID of the workspace and `ANTHROPIC_API_KEY` to your key, which is sent as a bearer token in the `Authorization` header. The `anthropic-version` header is optional for this endpoint, though the command above sends it as `2026-10-21`. Because the command passes no query parameters, it returns only groups and limiter types that have a workspace-level override, all in a single page.